For `name`, the frontmatter field in `SKILL.md` that labels an Agent Skill (a reusable package of instructions for Claude), four rules apply. The value has a maximum length of 64 characters. It may use lowercase letters, numbers and hyphens and nothing else, which rules out uppercase letters, spaces and underscores. It cannot contain XML tags. It also cannot contain either reserved word, `anthropic` or `claude`. This value passes all four:

```markdown
---
name: nda-review
description: Review nondisclosure agreements. Use when the user shares an NDA.
---
```